Tokens from workload authorization grants (beta), which a self-hosted Claude Managed Agents server obtains for each agent, are in the MCP server's hands once it receives them. It can use a token, pass it on, or write it into a tool result. A tool result joins the session history, so the token can appear there too. List only MCP servers whose operator you trust.